**Q: New to Claude here. Do I need to switch something on so Claude Haiku 5.5 reasons before it answers?**

No switch is needed. Claude Haiku 5.5 (`claude-haiku-5-5`) has adaptive thinking on by default. Adaptive thinking means the model itself determines when to think and how much thinking to do.

You may come across the term "extended thinking" while reading. That name refers to the manual `budget_tokens` mode on earlier models, which is a different mechanism from the adaptive thinking that Haiku 5.5 uses. To influence how deeply Haiku 5.5 thinks, use the `effort` parameter, which defaults to `medium` for this model on the Claude API.